**We launch in six weeks and expect way more traffic. Will our Claude API tier grow with us, or are the published numbers all we'll ever get?**

Your limits come from your usage tier, and the tier is not fixed. Organizations are placed on one automatically, based on usage history and account standing, and can move to a higher tier over time as they use the Claude API. The published figures are the standard limits for each tier. An organization that needs more can request higher limits, which is the route to consider when a launch date won't wait for history to build. Check your present tier and limits first on the Claude Console's Rate limits page, `platform.claude.com/spending/rate-limits`.